Worried about slow first replies, a developer at a food-delivery company plans a timer that pings Claude every so often to keep the support bot's prompt ready. Orders arrive around the clock, and the prompt is a few paragraphs long.

The Claude API has three prompt caching techniques for this worry: keep-alives, pre-warming and a longer cache duration. They are meant for one symptom, a slow first request after a quiet spell. All three are billed, and they gain nothing when traffic is steady or when the prefix, the cached opening part of the prompt, is short. The delivery bot meets both of those conditions, so the timer would add charges with no shorter wait. A bot with a long prefix and real gaps in traffic is the case for trying them, priced as a paid change and judged from the traffic logs.